To fill a review table across many documents at once, each document gets its own sub-agent and all of them work in parallel. A sub-agent's instructions are to read its whole document rather than a RAG chunk, locate the provision relevant to each column, and hand back a row with `{value, state, quote, location}` per column. Anthropic's claude-for-legal repository calls this the fan-out step of the corporate-legal plugin's tabular-review skill.